The second-model check guards against assuming that an eval win transfers between models. It applies when an artifact tuned with `/claude-api hillclimb` on one model will serve more than one. The winning version is re-run once on the other model or models before it is recommended, and the report gives per-model numbers. Failures are model-dependent, so a gain measured on one model doesn't carry over by default.